**Q: We run outreach at high volume, so cost matters. Which Claude model did Clay's users gravitate to, and why?**

Claude 3 Haiku drew the most interest. Anthropic's case study on Clay, the AI-powered sales outreach platform, says users quickly embraced the Claude model family once it was added, and Claude 3 Haiku in particular because of its balance of cost-effectiveness and quality. Clay Software Engineer Adam Eldefrawy made the volume argument directly: "You can scale and do a lot more volume on Haiku a lot more cheaply than any other model." That comparison is Eldefrawy's view at the time of the case study. He also said Clay's most advanced users "were really excited when we were able to ship Claude."